Scheduled deployments are native to Claude Managed Agents, according to the CLAUDE.md file in the anthropics/launch-your-agent repository. They let an agent run on a clock. One is created through this endpoint, using a cron expression plus a timezone:

```
POST /v1/deployments
```

CLAUDE.md adds that a deployment is tested with a manual `/run` call, and that `-X POST` is given explicitly.